A logistics company runs a nightly job that has Claude summarize delivery exceptions. The engineer who wrote it used her own credential, the same one she uses for a small script on her laptop. She is leaving next month, and the team wonders whether the job will survive.

It won't on that credential. On Claude Platform, a personal API key acts as one person and stops working when that person leaves the organization or is removed from it. Personal keys are the right choice for a tool that only you run, such as her laptop script.

The nightly job is a shared, unattended workload. If it has to use a key, it should get a service account key, which doesn't stop working when one person leaves. An organization admin creates it in the Claude Console by setting **Linked account** to a service account.